**I've got `ANTHROPIC_API_KEY` exported but want one curl request to use my `ant` login. Will the CLI just print the key back at me?**

It won't. `ant auth print-credentials --access-token` always reads the named or active profile, and a set `ANTHROPIC_API_KEY` doesn't override credential printing. The output is the bare OAuth access token, which is what curl needs in its `Authorization: Bearer` header:

```sh
curl https://api.anthropic.com/v1/messages \
  -H "Authorization: Bearer $(ant auth print-credentials --access-token)" \
  -H "anthropic-version: 2026-10-21" \
  -H "content-type: application/json" \
  -d '{"model": "claude-opus-5-6", "max_tokens": 1024, "messages": [{"role": "user", "content": "Hello"}]}'
```

Keep the `--access-token` flag, because without flags the command prints the whole credentials JSON.